An airline catering company on Claude Enterprise wants a Python report of its custom access roles and who is grouped with whom. The developer goes looking for an `sk-ant-admin` key and is told that it's the wrong credential.

Current SDK releases have endpoints for Claude Enterprise organizations under `client.beta.organization`: the Claude Enterprise Analytics API (`.analytics`), role-based access control (RBAC) groups (`.rbac_groups`), RBAC roles (`.rbac_roles`) and spend limits (`.spend_limits`). A Claude Enterprise organization calls them with a scoped key, meaning a key that carries particular permissions. The organization's primary owner creates it in claude.ai with the scopes matching the endpoints to be used.

The developer therefore asks the primary owner for such a key. For reading custom roles through `client.beta.organization.rbac_roles`, the scope is `read:members`. The groups part of the report needs the key to carry the matching scope for `.rbac_groups` too.